`monthly` is the only `period` value that the Claude Enterprise Spend Limits API supports. The `period` field sets the recurring window in which a member's spend limit is enforced and after which their spend resets, and for `monthly` that reset falls at 00:00 UTC on the first day of each calendar month. Together with `scope`, the period identifies a limit, so every spend limit is known by its `(scope, period)` pair. Clients should handle `period` as an open set and not assume that `monthly` is the only string they can receive.